An alert from self-hosted Claude Managed Agents reaches the whole recipient list at once, shows each person who else received it, and carries a link to the console on your server. Those behaviors trace back to the server's settings file: the list is `recipients` inside the `mail` section, and the link target is `console.url`. Here two addresses get every email:

```yaml
mail:
  host: smtp.example.com
  from: cma-server@example.com
  recipients:
    - alerts@example.com
    - user@example.com
  username: mailer
console:
  url: https://cma.example.com
```